**`limited` or `all`: default file downloads from SSH and WSL in Claude Desktop**

Two devices running Claude Desktop can treat file downloads from an SSH host or WSL differently although neither has the setting configured. A device with no profile, no policy and no other sign of an administrator gets `all`, provided it runs version 6.6395.0 or later. A device carrying any Claude Desktop profile or policy gets `limited` instead. Both values are what the `remoteFileDownloads` key resolves to when nobody has set it.